**`PermissionRequest` hooks and `onFailure: "block"`**

`PermissionRequest` is a Claude Agent SDK hook event on which `onFailure: "block"` depends on timing. The option, `on_failure="block"` in Python, blocks an action when a hook callback fails. For this event, the block counts only if it arrives before your app's `canUseTool` callback answers. Using the option requires TypeScript Agent SDK v0.3.317 or later, or Python Agent SDK v0.2.177 or later.